**`StrictHostKeyChecking` and machines made by `sshHostCommands`**

`StrictHostKeyChecking` is the SSH option that controls host key checking, and it matters for machines that a Claude Desktop `sshHostCommands` command creates. If it is set to `no` or `accept-new` and nothing records the key, users can connect to a different machine with no warning when your tool reuses a host name. Keep host key checking on for these hosts, and keep a `known_hosts` file for them.